A trip-planning assistant on the Claude API learns in an early turn that the traveler wants an aisle seat, and many turns later it books the flight. If the early turns have since been replaced by a model-written summary, the booking depends on what that summary kept. The feature that makes this replacement on the server is compaction. Any switch to it alters the content the model reads, so confirm on an eval that earlier facts are still recalled.